`/draft-response` is a slash command in Anthropic's Customer Support plugin that drafts a professional customer-facing response, tailored to the situation, the urgency and the communication channel. The plugin's README shows an illustrative use:

```
/draft-response Customer escalation — their integration
     has been down for 2 days and they're frustrated
```

The reply described in that example acknowledges the frustration, takes ownership, gives a clear action plan with a timeline and offers a call.